A records officer at a state transportation agency receives a request for communications from the past two years, including conversations staff had with Claude in the browser. The agency has since moved to Claude Desktop, and she asks IT where the old material can be pulled from.

The browser product was Claude for Government Web, which is now retired. When a legal hold or records request covers that web app, the agency should contact its Anthropic representative. The tools in the agency's own hands don't meet the need: administrators can't export users' web app conversations, the Compliance API and Analytics page leave out web app activity, and the import that each user runs is not a complete record. Her next step is to bring the request to the agency's Anthropic representative.